A coach using a strength-training app asks why the planning agent keeps skipping squats for one athlete. The developer has the `mem_...` ID of the agent's note on that athlete and currently lists the entire collection with text included just to find that one entry.

One call is enough. The note is a memory, a single text file in a Claude Managed Agents memory store (public beta, persisting across sessions). The Python SDK fetches it by ID, with the store passed as a keyword argument:

```python
mem = client.beta.memory_stores.memories.retrieve(memory_id, memory_store_id=store.id)
print(mem.content)
```

`retrieve` defaults to `view="full"`, so the content arrives without any extra parameter. The `view` setting matters mainly on list endpoints, where the default `"basic"` returns metadata only. The SDK sets the `agent-memory-2026-07-22` beta header on this call; adding `managed-agents-2026-04-01` returns a 400.